**Finding out whether a setting changed or data was removed**

An IT administrator at a law firm gets a complaint that several old Claude conversations are missing. She has been keeping a hand-written spreadsheet of configuration changes, but it shows nothing relevant. The firm is on the Claude Enterprise plan and uses custom data retention controls, which let a Primary Owner or Owner set how long chats and projects are stored.

Audit logs are the place to look. On the Enterprise plan, all retention-related actions and changes are tracked in audit logs automatically, so her spreadsheet is unnecessary for this purpose. The logs can be accessed to monitor two things: changes to retention settings and data deletion events.

The logs help explain what happened, but the conversations will not return if retention removed them, because data past its retention period is permanently deleted.